To confirm that a Zoom Smart Embed event comes from the expected origin, an integration should compare the event's origin with `https://applications.zoom.us`. The Zoom plugin for Claude, a partner-built plugin in Anthropic's knowledge-work-plugins GitHub repository, gives this security practice in the Smart Embed Event Contract of its phone skill, where the condition to validate is `event.origin === https://applications.zoom.us`.